**How do I tell whether a person or an automated identity started a self-hosted Claude Code session? I was planning to assume "no email means not a user."**

Avoid that test. In a session token from a Claude Code self-hosted environment (public beta on Team and Enterprise plans), the creator's identity is in the `act` claim. `act.email` holds the email address only when the creating surface recorded one, so its absence doesn't settle the question.

Look at `act.sub` instead. For a user, it's their Anthropic user ID in the form `user:<id>`. Sessions created by your organization's service identity carry an `agent:` subject. Treat a session as user-created only when `act.sub` has the `user:` prefix, not because some identity claim is present or missing.